**Troubleshooting: two Claude Tag rule events look identical**

*Applies to:* Activity Feed events for Claude Tag. The Claude Tag API is in beta and limited to Claude Enterprise organizations.

**Symptom.** The feed shows a `ccr_agent_proxy_rule_updated` event, but comparing it with the prior event for the same `rule_id` turns up no difference in `hosts`, `ports`, `methods`, `action` or `path_pattern_count`.

**Background.** A proxy rule is either a domain entry or the hosts and paths that get a Bundle credential. A rule event for a credential has the same fields as a rule event for a domain entry, so the symptom can arise for either kind.

**A cause to check.** The edit may have changed the wording of a path pattern or path prefix. Rule events never hold that text. `path_pattern_count` is only a number, so replacing one pattern with another leaves it where it was. For a credential, a change to `path_prefixes` alone records only `ccr_agent_proxy_rule_updated`, with no `ccr_agent_proxy_credential_updated` event beside it.

**Fix.** Get the current text from the object that the rule belongs to:

- For a domain entry, read the domain entry.
- For a credential, read the credential.
- For a read-only credential, open claude.ai, the one place where its paths appear.

**Another cause.** In an organization that uses a customer-managed encryption key, or couldn't be checked for one, rule events omit details of the change. The IDs remain, while fields such as `hosts` and `methods` come through empty, so successive events can match on those fields even after a real edit.